**Q: First week on our export tooling. The Compliance API can't find one of the local sessions I was asked to pull. What's my next step?**

Look the ID up in the list of local sessions, meaning sessions that run on users' machines:

```text
GET /v1/compliance/apps/sessions/local
```

When you got the 404 message `Local session not found.` and the session no longer appears in that list, either its content has aged past retention or the session is no longer in an organization your key can read. In both cases the transcript is not retrievable, so remove the ID from your queue.

Read the message text carefully first. If the list call itself returns `Local sessions are not available.`, keep your queued IDs instead.